Gardeners visiting a seed shop's website will soon be able to ask what to plant this month. The developer's draft puts the secret for Claude into the site's front-end script, on the theory that shoppers never look there.

Anyone who uses a webpage can read a credential in that page's code, so the draft exposes the secret to every visitor. A web app should call the Claude API from its own back end and not from code running in users' browsers.

The typical arrangement has two hops. The shop's web front end sends the question to the shop's back end. The back end holds the credential and calls the Claude API. It should create a new request for that call, because a browser request forwarded as it is keeps its `Origin` header and is treated by the API as a browser request.